**Our project pages sit under github.io. May I wildcard that, or just use `*`, in a Claude Tag credential?**

Neither is accepted. In `allowed_hosts`, the list of hosts that get the secret, the Claude Tag API (beta, Claude Enterprise organizations only) refuses `*` alone and any `*.` entry that spans unrelated owners, such as `*.github.io` or `*.com`.

Wildcards do work under a single owner's domain. The entry `*.example.com` matches every host under `example.com` at any depth, but it leaves out `example.com` itself. A plain entry such as `api.example.com` matches that one host. Covering a domain together with its subdomains takes two entries:

```json
{"allowed_hosts": ["example.com", "*.example.com"]}
```